Continuous validation of architectural patterns, automated refactoring at scale and proactive detection of quality risks ahead of production were three future uses for Claude that one customer foresaw. They were described as opportunities rather than shipped features, and they fit a plan to extend quality assurance beyond newly generated code to whole codebases, legacy and existing systems included. The customer was Qodo, and its Product Manager, Avishay Bikowsky, set out that focus in Anthropic's customer story on the company.